A federation rule maps a SPIFFE workload's token to an Anthropic service account for Claude API access. Its body names the issuer, the claims to match, the target service account, the workspace, the OAuth scope, and the access token lifetime. Once the rule exists, set the workload's `ANTHROPIC_FEDERATION_RULE_ID` environment variable to its `fdrl_...` ID.

```json
{
  "name": "spire-inference-worker",
  "issuer_id": "fdis_...",
  "match": {
    "subject_prefix": "spiffe://prod.example.com/ns/inference/sa/worker",
    "audience": "https://api.anthropic.com"
  },
  "target": {
    "type": "service_account",
    "service_account_id": "svac_..."
  },
  "workspace_id": "wrkspc_...",
  "oauth_scope": "workspace:developer",
  "token_lifetime_seconds": 600
}
```